**The exit code 1 carveout for injected commands in Claude Code skills**

The exit code 1 carveout is the single exception to how Claude Code judges injected commands, the `` !`<command>` `` placeholders that run before a skill is sent to Claude. Under the default `bash` shell, any non-zero exit code is a failure and aborts the skill invocation. The carveout treats exit code 1 from search and comparison commands as a normal result and injects their output. It stops at 1: an exit code of 2 or higher fails even for those commands.